**Retrieve API Key (Admin API)**

Retrieve API Key is an Admin API endpoint, documented in the Claude API's beta Organization API, that returns information about a single API key in your organization, looked up by its ID. It requires an Admin API key, is intended for programmatic key management, and never returns the key's secret value. Viewing or creating your own API keys is done on the API keys page of the Claude Console.

```
GET /v1/organizations/api_keys/{api_key_id}
```